Renaming a configuration key across dozens of files, Yusuf switched Claude Code into the mode that accepts edits, yet an older installation still stopped for approval each time Claude wanted to run a find-and-replace from the shell. He clicked through the prompts one after another.

The mode is called acceptEdits, and it has a set of auto-allowed commands, meaning commands permitted automatically. Claude Code 1.0.117 (September 19, 2025) added `sed`, the command-line text editing tool, to that set. With that release, `sed` was allowed automatically while acceptEdits mode was active.

The change was specific to acceptEdits mode. Yusuf checks his installation with `claude --version`, and he keeps in mind that choosing this mode means `sed` commands are among those that are auto-allowed.